A small business that wants guidance on AI use policies can find it in a Claude Academy course. The topic is part of the course content and comes up again in the final quiz, which a learner passes by scoring 80% or higher. The course that offers this policy guidance is called AI Fluency for Small Businesses.